**What shape is the List Workspace Members response?**

*Writing types for a client. Top-level fields and nullability for the Claude API's Workspace member list, please.*

The List Workspace Members endpoint returns an object with four top-level fields:

- `data`: an array of WorkspaceMember objects, the members on this page
- `first_id`: a string or null, the first ID in `data`
- `has_more`: a boolean that says whether more results exist in the requested page direction
- `last_id`: a string or null, the last ID in `data`

Make `first_id` and `last_id` nullable in your types, because either can be null. The members themselves are nested under `data`, so don't parse the body as a bare array. The other three fields exist for pagination.